The owner of a four-person marketing agency likes the idea of thinking aloud with Claude but stalls on what to say first. Anthropic listed four starting points for voice mode in the Claude apps when it announced the July 23, 2026 update. One is to practice an important conversation and ask Claude for feedback on communication style. Another is to talk through a client pitch and ask Claude to find gaps in the logic. A third is to brainstorm ideas for a product roadmap and ask Claude to validate them with competitive research. The last is to ask Claude for help evaluating a few different hypotheses for why a recent video went viral. With a client meeting on Thursday, the owner picks the second and speaks his pitch from the opening line.